Will a 2560x1600 capture of a bus depot's dispatch board be accepted as it is? The developer checks only the width and assumes so.

Her agent uses Claude's computer use toolset, `computer_toolset_20260801`. Every model that supports it is in the high-resolution tier of Claude Opus 4.7 and later models, which sets two ceilings: 2,576 pixels on the long edge, and 4,784 visual tokens in total (approximately 3.75 megapixels). Visual tokens are counted as `⌈width / 28⌉ × ⌈height / 28⌉`. A Python check covers both:

```python
import math

def fits(width, height):
    tokens = math.ceil(width / 28) * math.ceil(height / 28)
    return max(width, height) <= 2576 and tokens <= 4784
```

Her capture passes the edge test but counts 92 × 58 = 5,336 tokens, so it needs shrinking. On this tier, screenshots should be sized to the visual-token limit rather than to a pixel total.